# Self-check quiz: credentials and workspace access in the Anthropic Terraform provider

**1. Your provider block uses an Admin API key. May it set `workspace_id`?**
No. An Admin API key is organization-level, and so is a federation or login token whose sole scope is `org:admin`. A block using any of them can't set that argument.

**2. What does an `org:admin`-only federation token need to manage organization webhooks?**
Unlike an `org:admin`-only login, this token is tied to a workspace. That workspace must be the organization's default workspace.

**3. You signed in with a login that isn't limited to `org:admin` and picked no workspace. Where does the provider act?**
In the organization's default workspace. By comparison, a workspace-scoped Developer API key uses its own workspace. A federation profile not limited to `org:admin` uses its rule's workspace, or the profile file's `workspace_id` when the rule covers several or all workspaces.

**4. You destroyed an `anthropic_federation_rule_workspace`, and the rule is still enabled in that workspace. Why?**
Destroy normally disables the rule there, but a rule whose `applies_to_all_workspaces` is `true` remains enabled.

**5. Should a billing member get an `anthropic_workspace_member` resource?**
No. Billing members and organization admins have a role in every workspace already, and the API rejects adding or removing them. The resource suits organization roles such as user or developer.

**6. Which credential do the beta `anthropic_beta_claude_tag_*` resources take?**
An Enterprise Admin API key. These resources manage Claude Tag in Slack for a Claude Enterprise organization and need their own configuration or provider block pinned to it. Any other block in a shared configuration should set `profile`, or it can pick up that key from `ANTHROPIC_API_KEY`.